**Reproducing legacy and modern MCP behavior on a local machine**

To watch how the MCP Inspector treats a server from before the 2026-07-28 MCP revision (legacy) versus one as of that revision (modern), a developer can build servers that come with the Inspector's own code. The last command below returns to the repo root.

```bash
git clone https://github.com/modelcontextprotocol/inspector
cd inspector && npm install && npm run build
cd clients/web && npm run test-servers:build && cd ../..
```

What these commands produce are the composable test servers, each driven by a JSON config.